A data engineer, Yusuf, works in Claude Desktop in two ways: on his own laptop and over SSH on a build server. His admin centrally turned off background tasks and set a maximum timeout for shell commands. The laptop session obeys both, while the remote session obeys neither.

The admin set `CLAUDE_CODE_DISABLE_BACKGROUND_TASKS` and `BASH_MAX_TIMEOUT_MS` under `env` in the JSON on the Enterprise Admin Console's **Claude Code** page. In Claude Desktop 20.24353.0 or later, variables that turn off a feature, along with timeouts and size limits, are followed only by Code sessions outside SSH and WSL.

SSH and WSL sessions follow only the fields on the **Desktop 3P** pages and, in Claude Desktop 20.24353.0 or later, some `env` variables, such as `DISABLE_TELEMETRY`. For a rule that has to reach Yusuf's remote session, the admin looks for a field under **Organization settings > Desktop 3P**.